A poet suspects that someone using Claude is copying her published work without permission, and she has drafted a complaint with no idea where it should go. The Anthropic Privacy Center (privacy.claude.com) has an article for her case: "I think a user is infringing my copyright. How do I report it?" It is in the Consumers collection, which covers the Claude Free, Pro and Max plans.

That collection handles two other legal and rights matters. "What is Anthropic's policy for handling governmental requests for user information?" sets out how Anthropic treats government requests for information about users. "Privacy rights requests relating to Anthropic's training data" concerns privacy rights requests about the data used in training. For the poet's goal of reporting a suspected infringing user, the copyright article is the one to follow.